**`handle_zoom()` inputs and output**

`handle_zoom(original, view_size, x1, y1, x2, y2)` executes a zoom call in the Claude Cookbook's Python zoom tool. `original` is the full-resolution Pillow image. `view_size` is the width and height of the copy Claude saw, produced by `prepare_image()`, the helper that resizes an image to fit the model's limits before upload. That size defines the coordinate space of `x1`, `y1`, `x2` and `y2`. The function returns a list of text and image blocks that serves as the tool result content.

```python
from anthropic.types import ImageBlockParam, TextBlockParam

def handle_zoom(
    original: PILImage.Image, view_size: tuple[int, int], x1: int, y1: int, x2: int, y2: int
) -> list[TextBlockParam | ImageBlockParam]:
```